Chloe builds an internal dashboard where a reviewer approves Claude's actions. Sometimes the reviewer leaves with an approval request still open, and her backend has to shut the run down. She has been killing the process directly.

How she stops a non-interactive Claude Code run (`claude -p`) decides what happens to a waiting permission prompt. Sending SIGTERM to the process leaves the prompt unanswered, and Claude Code exits with code 143.

Closing the session through the Agent SDK works differently. The SDK ends Claude Code's input before it sends any signal, and Claude Code cancels the prompt as soon as the input ends. If Chloe wants the pending request cancelled rather than left open, her program should close the session through the Agent SDK instead of signalling the process.